Colin owns the organization for an engineering division, and his team keeps bumping into a dollar limit before the week is over. He can see the number on screen but finds no way to edit it, and he assumes his permissions are broken.

They are working as designed. In Claude for Government, the limit is a **spend cap**, which restricts how much one organization can spend from its billing account in a 5-hour or 7-day window. Spend caps are set by tenant administrators. Organization owners can view their own caps on their organization's Billing page, but they cannot change them. Colin's route is to ask a tenant administrator, who edits caps from the tenant's Billing page. If the administrator raises or clears the cap, the change takes effect immediately and the organization's next request is admitted.